**Q: My JSON library writes unused optional fields as `null` or empty values. srt-proxy will ignore those in my decider's replies, won't it?**

It won't. The decider protocol of Anthropic Sandbox Runtime's `srt-proxy` reads frames (its length-prefixed JSON messages) strictly. A `null` anywhere breaks the protocol, and so does an optional field sent empty as `false`, `""`, `{}` or `[]`. Optional fields have to be left out. The protocol is also broken by bytes that are not UTF-8, a string with a lone surrogate, anything but a single JSON object, a duplicate key, a field the message does not have, or a header name that is not a lower-case token. A control character in a header value or a reason breaks it as well; tab is exempt, and C1 controls count.